**Q: I'm new to the TRES Finance plugin, and I noticed the invoice matching skill is supposed to open by telling me my organization's name. I already know where I work, so why the announcement?**

It is a check on your credentials. The `tres-invoice-bill-matching` skill for Claude Code tells Claude to begin by calling `get_viewer` and then report the result in the form "You're connected to **{orgName}**.", with your organization's name filled in. The skill's stated reason is that this makes mistakes recoverable when someone has the wrong token. If the name shown is not the organization you meant to work in, you learn it at the very start of the session, before any invoice or bill has been matched to a transaction.